The Bio Research plugin for Claude has five workflows that its marketplace listing names as common: literature review, single-cell analysis, sequencing pipelines, drug discovery research, and clinical trial design. The listing introduces them with the word "include," so the five are examples of typical use of the plugin by life science researchers rather than a closed list.